**What happens after six missed days**

A daily local scheduled task in Claude Code Desktop that missed six days runs once when the computer wakes, not six times. On wake and on app start, Desktop reviews the past seven days for each task, keeps only the latest missed time, and drops the earlier ones. It then starts one session for that time and shows a notification. This one makeup execution is called a catch-up run.